A `code_execution` call with no result block, next to a client `tool_use` block, can mean paused code instead of a server tool that has yet to start. The clue in the Claude Messages API response is a `caller` field on the `tool_use` block pointing to the `code_execution` block. Reply with the usual user message of `tool_result` blocks and pass back the `container` `id`; execution picks up again, and more than one exchange may pass before its result appears. This behavior belongs to programmatic tool calling.